**Which subjects are off limits when drafting questions for a Claude usage report**

A finance analyst with analytics view access is preparing budget evidence on how three teams use Claude. She keeps a spreadsheet of questions that department heads have suggested and needs a way to screen them.

Her tool is smart reports, available on Claude Enterprise plans once turned on in organization settings. It defines seven categories of restricted topics:

1. Protected characteristics
2. Health and medical
3. Union activity
4. Harassment, whistleblower, or legal
5. Political or religious views
6. Personal life
7. Sentiment about people

She should strike any suggested question that falls in one of these, because custom questions can't address them. Sessions that Claude identifies as involving any of the seven feed only aggregate analysis and appear without a summary. Both rules are permanent for every report.